A product lead at a security software company is preparing a debate for her team: add an AI assistant on top of the existing rules engine, or rebuild around the model? She wants a practitioner's statement of the rebuild position.

Dan Shiebler, co-founder and CTO of the cybersecurity startup Artemis, gives one in Anthropic's case study of his company. "You can't bolt intelligence onto a fundamentally static architecture," he says. "You have to start over, with AI as the reasoning engine, not an add-on." His remark follows the case study's account of traditional security stacks, which rest on static rule sets and manual investigation workflows. Artemis acted on that view by building an AI-native platform in which Claude provides the core reasoning for its security agents.